**We reorganize the paths in our memory store now and then. I'm assuming that if I reference a memory by ID in the Anthropic Terraform provider, a path change won't alter that ID. Is that right?**

Yes. A memory's ID stays the same when its path changes, and the ID is what you pass to retrieve, update or delete a memory (a text document at a path inside a memory store).

In the `anthropic_beta_memory` data source of the Anthropic Terraform provider, that ID shows up in two places. The optional `memory_id` argument holds the ID of the memory to retrieve, and the read-only `id` attribute holds it as well. Both use the form `mem_...`, which is different from the `memstore_...` form that identifies the store.